**Can I ban one GitHub organization's plugin marketplaces in Claude Code? And if a source is both allowed and banned, which wins?**

Use the `blockedMarketplaces` managed setting, a blocklist of marketplace sources. It accepts the same source objects as the `strictKnownMarketplaces` allowlist. This policy blocks every marketplace repository under one GitHub owner:

```json
{
  "blockedMarketplaces": [
    { "source": "github", "repo": "untrusted-org/*" }
  ]
}
```

The block wins in a conflict. Claude Code checks `blockedMarketplaces` before the allowlist, so a source that appears on both lists is blocked.